A developer-experience lead, Jonas, unzips each plugin build by hand to confirm that the pull request review skill made it in. The upload response can tell him that.

Create Plugin Version (`POST /v1/organizations/plugins/{plugin_id}/versions`), an endpoint of the Plugins API, returns the stored version with a `components` array listing what the version contains. In a sample response, the entry has `description`, `name`, and `type`:

```json
"components": [
  {
    "description": "description",
    "name": "review-pr",
    "type": "skill"
  }
]
```

Jonas can look for an entry with `name` equal to `review-pr` and `type` equal to `skill`. His check has to allow for `components` being null, which means the contents were not enumerated.

The Plugins API requires a Claude Enterprise organization. It is closed to Claude Platform (Claude Console) organizations and to organizations with HIPAA readiness enabled.